Why might Anthropic turn down the attachment of an otherwise valid AWS KMS key on Claude Platform on AWS? For customer-managed encryption keys (CMEK), Anthropic can refuse when either of two prerequisites is unmet. To avoid that, confirm ahead of time that Anthropic has approved your organization for Access Transparency and that the Compliance API is turned on.